`session.status_run_started` is the event for which the deployed Cloudflare Worker demo in anthropics/claude-quickstarts is registered as a webhook. The Worker's URL is entered in the Console under Manage → Webhooks, in the same workspace as the self-hosted environment. The Console then issues a `whsec_...` secret, which is copied and set in place of the placeholder used at deploy time:

```sh
npx wrangler secret put ANTHROPIC_WEBHOOK_SECRET
```